Fixes for some issues and one optional setting made up the whole July 28, 2025 update to Claude's text editor tool, which views, creates and edits files. The setting was `max_characters`, a control over truncation when Claude views a large file, and it is not compatible with earlier versions. Nothing else changed relative to the preceding version, `text_editor_20250429`. The update was published as `text_editor_20250728`, and it is the current version in the tool's change log.